Apple's Simulator app, or Device Hub on Xcode 27, also shows any simulator device that Claude boots from Claude Code Desktop. The device isn't visible only in the iOS Simulator pane, the public beta feature on macOS that streams the simulated screen next to the conversation. It works the other way as well: Claude can install your app on a simulator device that you already have booted.